**How are AOV, LTV and CAC defined in the data-context-extractor example glossary?**

The glossary in the example skill from `data-context-extractor`, part of the `data` plugin in Anthropic's anthropics/knowledge-work-plugins repository, defines them for the fictional e-commerce company ShopCo. Two of the three rely on NMV (Net Merchandise Value), which is gross order value minus returns and discounts.

AOV, Average Order Value, is NMV divided by order count, with $0 orders excluded. LTV, Lifetime Value, is the total NMV per customer since their first order, and the glossary notes it is a rolling calculation that updates daily. CAC, Customer Acquisition Cost, is marketing spend divided by new customers, calculated by cohort month.